"We were granted access, so is our traffic covered now?" Not yet. Coverage begins workspace by workspace, as an Organization Admin enables it in the Claude Console. The grant does change something organization-wide: it activates the Compliance API. Keeping these two levels apart avoids a false assumption when rolling out Enterprise Frontier Safeguards, the beta feature, on Claude Platform on AWS.